# Risk register: shortcuts that weaken a Claude browser agent

Each entry names a shortcut in deploying the browser toolset, which is in beta in the Claude Python and TypeScript SDKs, and gives the practice that replaces it.

| Shortcut | Problem | Practice |
|---|---|---|
| Reusing a developer's everyday browser profile | `javascript_exec` runs script with the page's own authority, including cookies, storage, and signed-in sessions | Start from a fresh profile, signed in to nothing whose data or actions you wouldn't give Claude |
| Leaving credentials in the browser's environment | They sit on the host that Claude's browser runs on | Keep them out of that environment |
| One long-lived container for all sessions | Sessions aren't isolated | A dedicated, minimal-privilege container or VM per session |
| Running as root on a writable root filesystem | More privilege than the browser needs | A non-root user, and a read-only root filesystem where the browser allows it |
| Mounting a shared working directory | Host files or other tools' files become reachable | Mount only configured upload and download directories; share no filesystem with other tools Claude can call |
| Relying on `BetaLocalFilePolicy` (`BetaNodeFilePolicy` in TypeScript) for a browser in another container | It checks the SDK process's filesystem, not the browser's, and the SDK can't tell that the browser is remote | Count it as no protection there |
| Printing a hosted session's connection URL in an exception | The URL can carry a key | Keep it and the provider's API key out of logs, tool results, and error text |
| Ignoring a provider's session recordings | Each is a further copy of what Claude saw and typed | Read the provider's retention terms, which govern the copy |